A corporate trainer named Felipe has Claude make interactive lessons in the desktop app. He would like a lesson to play a short clip and to call on Claude from inside the page, and he needs to tell IT what to review.

What artifacts (the lessons Claude makes for him) may use in Claude Desktop on 3P (third-party deployments) is set by four managed-configuration keys in the Capabilities category. The clip falls under `artifactsEmbeddedVideosEnabled` ("Allow embedded videos in artifacts"), and calling on Claude under `artifactsClaudeEnabled` ("Allow Claude in artifacts"). The other two are `artifactsConnectorsEnabled` ("Allow artifact connectors") and `artifactsDeviceAccessEnabled` ("Allow artifacts to use devices").

IT can use the Admin Console, since all four keys also work with it. An MDM (mobile device management) profile, the local configuration file or a bootstrap server serves too, unless a label in the key's entry says otherwise.